`mountPath("/data.csv")` sets where an uploaded file is mounted in a Managed Agents session created with the Anthropic Java SDK. It belongs to the `BetaManagedAgentsFileResourceParams` builder, next to `.fileId(file.id())`. The finished object goes into `.addResource(...)` on `SessionCreateParams.builder()`, the builder that also receives `.agent(agent.id())`, `.environmentId(environment.id())` and `.asyncTools(...)`. The agent must already exist before the beta create call runs.

```java
var session = client.beta().sessions().create(SessionCreateParams.builder()
    .agent(agent.id())
    .environmentId(environment.id())
    .asyncTools(BetaManagedAgentsSessionAsyncToolsEnabledParams.builder().build())
    .addResource(BetaManagedAgentsFileResourceParams.builder()
        .fileId(file.id())
        .mountPath("/data.csv")
        .build())
    .build());
```